Last month's eval for a coding agent on Claude Opus 5.5 produced a score the team wants to reuse as its starting point. Looking through the logs, an engineer notices that several long sessions ended in 400 responses after old tool results had been trimmed from the history.

Those errors matter. Under preserved thinking, the Claude API checks each replayed `thinking` block against the conversation that produced it, and a rewritten earlier turn either loses the later reasoning (`drop_block`) or fails the request (`error`). In the three-arm protocol for validating a migration, Arm 1 reuses the eval's existing score for the current harness. That score is a clean baseline only if the earlier runs got no 400s from this check. The engineer therefore inspects the cause of each 400; if any came from the preserved-thinking check, the old score cannot be treated as clean.